Four enterprises form the sample for a study of what business value Claude Code delivers. The research covers how each of them applies Claude Code across the software development life cycle and the value they have realized. IDC conducted it with sponsorship from Anthropic, and the findings appear in "Understanding the business value of Claude Code."